**What comes back after a successful workspace role change**

After the Claude API's beta Update Workspace Member endpoint answers with status 200, the caller can read the User, the Workspace and the role from the response body. In a sample response, `user_id` is `"user_01WxYzAbCdEfGhJkMnPqRsTu"`, `workspace_id` is `"wrkspc_01AbCdEfGhJkLmNpQrStUvWx"`, `workspace_role` is `"workspace_admin"` and `type` is `"workspace_member"`. The returned object is a `BetaWorkspaceMember`.